**Q: My demo is meant to show the release note landing before the fake deploy completes, but the order keeps flipping. Bug?**

That's expected. With async tools in Claude Managed Agents (beta, header `managed-agents-2026-04-01`), your client runs a custom tool in the background while messaging the agent. For a release agent on `claude-opus-5-6`, the wording and order of the messages differ from run to run, and a stand-in that sleeps only 2 seconds can finish before the draft is written. Lengthen the sleep in your Python stand-in to 60 seconds:

```python
def run_deploy(tool_input: dict[str, object]) -> str:
    time.sleep(60)
    if "branch" not in tool_input:
        raise ValueError("branch is required")
    return "Deployed to staging."
```

Then run the program again with a new session. The longer wait gives the reply to your follow-up message time to arrive first.